**Q: New to this. When I run a local session in the Code tab of Claude Desktop, does my code stay entirely on my laptop? And what about SSH sessions?**

Not entirely. In a local session, Claude Code processes your code on your machine, but the conversation and code context are still sent to a model provider. SSH sessions send them the same way.

The destination is whichever model provider your deployment configures. By default, that is Anthropic's API, and if your deployment is configured for a different provider, local and SSH sessions send their conversations and code context there.

Cloud sessions differ on this point: they send conversations and code context to Anthropic's API, even when they run in a self-hosted environment.